**Q: I wrote a hook that's supposed to refuse Opus 4.6. How can I tell it's working?**

Try the switch yourself. Assuming it's a PreModelSwitch hook, the event Claude Code v2.1.251 or later runs before a requested model change, start from a session that is running a different model and enter:

```
/model claude-opus-4-6
```

With a working hook, Claude Code stays on the current model and reports that a PreModelSwitch hook blocked the switch. The reason it shows is the message your hook wrote to stderr before exiting with code 2, for example "Opus 4.6 is retired for this project. Use a newer model." For a hook that blocks another model, pass that model's name to `/model` instead.